A recent graduate, Devon, is applying for warehouse logistics roles. Each employer's site makes him click through several screens, sign in, and fill out a long form, and some details show up only after he has clicked a few buttons. He wonders whether Claude can be given a way to work on such sites.

The TinyFish plugin in the Claude marketplace is meant for this kind of work. According to its listing, it is used for automation on real websites: navigating pages, clicking through multi-step workflows, logging in to websites and account portals, and filling out and submitting web forms, online applications and job applications. The listing also names extracting structured data that only appears after real page interaction, which matches the details that stay hidden until Devon clicks.